**Do I have to restart my Claude Code self-hosted runners whenever the proxy token rotates?**

No restart is needed. When `--proxy-authorization-command` or `--proxy-authorization-file` is set (Claude Code v2.1.238 or later), the runner sends proxy traffic through a local listener of its own. Each time that listener opens a connection to your egress proxy, the runner executes your command again or rereads your file and puts the result in the `Proxy-Authorization` header. New connections therefore carry the new token.

Existing connections are the exception. One that's already open keeps working with the old token until your proxy closes it or the runner exits. Self-hosted environments are in public beta on Team and Enterprise plans.